**An error killed the agent's turn, yet runtime on my Claude Managed Agents session kept climbing. Async tools are on. Bug?**

This is expected behavior. With async tools (beta), the agent makes its tool calls from short scripts that it writes, and those scripts can remain open after the agent itself stops. Whether an error or a model refusal caused the stop, runtime continues to accrue for as long as the open scripts work. It can accrue even while the server has paused them.

A stopped agent is therefore not the same thing as a stopped clock, since open scripts can keep the session `running`. To notice such stops, read `stop_details` on idle events and watch for `session.error` events.